**Worked example: a multifile refactor with Claude Opus 5 and subagents**

A developer wants to replace a logging layer across a large service, using an agent harness (the program that runs the model and its tools) built around Claude Opus 5.

**Is this a good fit?** Larger refactors belong with multifile features and end-to-end feature work among the difficult coding tasks where Claude Opus 5 is strongest. A single-turn edit would also succeed, with less difference from earlier models.

**The handoff.** She writes the entire specification into the first message and lets the run proceed. That arrangement is where Claude Opus 5 performs best, and it completes the task without leaving placeholders or stubs.

**Delegation.** Her harness supports subagents, helper agents that take on parts of the job. Claude Opus 5 coordinates them well: one agent writing and another verifying is an effective pattern, and agents seldom overwrite one another's work. Her budget is tight, so she caps delegation.

**Progress messages.** Claude Opus 5 tends to announce its next step, and its agentic messages often run longer than prior models'. She specifies the cadence:

```text
Before your first tool call, say in one sentence what you're about to do. While working, give a brief update only when you find something important or change direction. When you finish, lead with the outcome: your first sentence should answer "what happened" or "what did you find," with supporting detail after it for readers who want it.
```

For more narration or another style, she would describe the updates and supply samples, since positive examples tend to work better than lists of what to avoid.